**We hardcoded our Claude API rate ceilings in a config file. Does the API tell us the maximums itself?** *The file goes stale whenever our tier changes, and nobody remembers to update it.*

It does. Claude API responses include four `-limit` headers, and each states a maximum allowed within any rate limit period:

- `anthropic-ratelimit-requests-limit`: the maximum number of requests.
- `anthropic-ratelimit-tokens-limit`: the maximum number of tokens.
- `anthropic-ratelimit-input-tokens-limit`: the maximum number of input tokens.
- `anthropic-ratelimit-output-tokens-limit`: the maximum number of output tokens.

These are ceilings, not the amount you have left; the matching `-remaining` headers carry that. One caution before you copy values over: the `anthropic-ratelimit-tokens-*` headers show the most restrictive limit currently in effect, which can be a workspace's limit instead of your organization's.